Sign in with your organization is the option that starts a first sign-in to Claude Desktop with Claude for Government. Selecting it displays a pairing code in Claude and opens the browser. In the browser, enter your work email, select Continue, and complete your agency's usual sign-in. Read and acknowledge the system-use notification, confirm that the browser's code matches the one in Claude, and select Approve. After returning to Claude, you may be asked to confirm the account; if so, verify that the email address is yours and select Continue.